`Upstream API returned error status code: 400 ... invalid param` is an error covered by the zoom-mcp runbook in the partner-built Zoom plugin for Claude. According to the runbook, it likely means that an invalid parameter value was passed through to the underlying Zoom API. The fix is to correct the specific argument value, such as `parent_id` for Docs creation on the dedicated Zoom Docs server.